**Standard image tier: two resize examples**

The standard image tier in the Claude API covers all models other than Claude 4.7 and later, with a maximum long edge of 1568 px and a maximum of 1568 visual tokens. Visual tokens are `ceil(width / 28) * ceil(height / 28)`. On this tier a 1920x1080 screenshot becomes 1456x819, not the 1568x882 that scaling to the edge would suggest. A 1075x1520 scan becomes 924x1307, even though both of its sides are under 1568 px, because its 2145 visual tokens exceed the limit.